Built-in tools, such as `bash`, execute on a worker that serves the session's environment in self-hosted Claude Managed Agents. A call to one of these tools normally leaves the session running. The exception arises when no worker takes the call for about 3 minutes: the session then pauses until a worker returns the result. Your code has no answer to supply during that pause. Hold the event stream open, and the turn continues once a worker runs the call.